**Q: Can someone just give me a complete curl command for archiving a Claude Managed Agents session on Amazon Bedrock? I'm not sure what JSON to send.**

This command sends no JSON at all. It calls the beta Archive Session endpoint with no request body, and the session is identified in the URL:

```bash
curl https://bedrock.$AWS_REGION.amazonaws.com/anthropic/v1/sessions/$SESSION_ID/archive \
    -X POST \
    -H 'anthropic-version: 2026-10-21' \
    -H 'anthropic-beta: managed-agents-2026-04-01' \
    --aws-sigv4 "aws:amz:$AWS_REGION:bedrock" \
    --user "$AWS_ACCESS_KEY_ID:$AWS_SECRET_ACCESS_KEY" \
    -H "x-amz-security-token: $AWS_SESSION_TOKEN"
```

Set five shell variables before running it: `AWS_REGION`, `SESSION_ID`, `AWS_ACCESS_KEY_ID`, `AWS_SECRET_ACCESS_KEY` and `AWS_SESSION_TOKEN`. The `-X POST` flag sets the method, the two `anthropic-` headers give the API version and the beta value, and the last three lines handle AWS Signature Version 4 authentication.